**The manual accumulation pattern and its place**

The manual accumulation pattern is the approach in which application code joins the `partial_json` fragments of a streamed Claude tool call and parses them when the block closes. It suits an SDK that provides no accumulator helper, and it suits a developer who wants full control over how the input is assembled. Outside those cases the work can be handed off: where an Anthropic SDK includes an accumulator helper, the helper puts the fragments together automatically, and the application does not need its own concatenation code.